Last month Lucian, an Owner of his architecture firm's Claude Enterprise organization, approved a flagged plugin for the design team. A new version has now been uploaded, and a banner is back. He assumed his earlier approval was permanent.

With skill and plugin scanning, "Allow anyway" covers only the one version it was selected for. Every new version is scanned again, so the update received its own result. Before approving it, Lucian should keep the reach of that choice in mind: allowing a version clears the scan's banner for everyone with access to the item, whether it had been blocked or had carried a warning. His designers would no longer see the caution. He should allow the new version only once he has reviewed it and trusts its origin.